An engineering lead at a brokerage has designed a custom agent, but his small team has no appetite for hosting it or building the machinery around it, such as session handling and tracing.

Claude Managed Agents divides the work along that line. It is Anthropic's suite of composable APIs for building and deploying cloud-hosted agents on the Claude Platform, Anthropic's API for custom applications. The firm builds the agent on the platform, and Anthropic runs it as a cloud service and handles the runtime.

Anthropic's guide "Claude for the financial industry" lists the production scaffolding that comes built in: long-running sessions, scoped permissions, managed credential vaults and full execution tracing. It names platform and engineering teams as the primary users, and gives the hosting location as the Claude Platform, hosted by Anthropic.